**One very busy repository dominates our Claude Code Review spending. Can I cap only that repo, and who's allowed to do it?**

An Owner can give an individual repository its own monthly spend limit. Claude Code Review and PR Steward each have a separate limit there, and you can set one of them or both.

Keep three details in mind. The amounts are US dollars at list price, before discounts. Repository spend resets on the first day of each month, in UTC. And a repository limit doesn't replace your organization's other limits, which continue to apply, so reviews can still be skipped because an organization-level limit or the usage credits balance ran out.